You expected Claude to look up inventory and then reserve an item, but neither call is in the response. If the lookup tool uses strict tool use (`strict: true`) on the Claude API, generation may have ended early. A strict call that fails to match its schema at an early stop is dropped together with every later call, and a streaming client can be left holding an unclosed block. Check the stop reason, and execute nothing unless it is `tool_use`.